**What exactly is Chatbase, and where does Claude fit in?**

Chatbase is an AI-driven customer support platform, and it uses Anthropic's Claude to power that support. Businesses use it to give their customers instant, personalized help on web chat, WhatsApp, Slack and Instagram. Its practical purpose is to let a customer service team hand routine inquiries to automation without losing the company's brand voice or its professional standards. Anthropic published a Claude Platform case study about Chatbase, titled "Chatbase helps companies deliver instant, personalized customer support with Claude," which describes this setup.